A teacher-facing grading tool on Claude Opus 5.5 should show how the model reached each mark, but the thinking blocks arrive empty. On that model the default for `thinking.display`, the Messages API field that sets which text thinking blocks hold, is `"omitted"`. Setting it to `"summarized"` fills them in, and no beta header is needed:

```json
{"thinking": {"type": "adaptive", "display": "summarized"}}
```

With this value, reasoning blocks hold summary text. Progress update blocks, the other kind of thinking block, hold summary text as well, and nothing tells a progress update from reasoning. The grading tool can put all of this text in one panel, but it can't sort it into separate reasoning and status areas. A product that wants only the progress text can use `"updates"`, which needs the `thinking-display-updates-2026-08-18` beta header.